# A Session Timeline of Claude Code Hook Patterns

The plugin-dev plugin in anthropics/claude-plugins-official documents hook patterns in its hook-development skill's reference, "Common Hook Patterns". Each pattern attaches to an event through a matcher, and each hook is either a prompt hook (written instructions) or a command hook (a shell command). Five patterns are arranged here by the moment in a session that each serves.

**At session start.** Context Loading uses a SessionStart command hook with matcher "*" to run `bash ${CLAUDE_PLUGIN_ROOT}/scripts/load-context.sh`, so that project-specific settings are detected and configured automatically.

**Before a Bash command.** Permission Confirmation, a PreToolUse prompt hook with matcher "Bash", secures user confirmation for potentially destructive commands. Its prompt reads:

```
Command: $TOOL_INPUT.command. If command contains 'rm', 'delete', 'drop', or other destructive operations, return 'ask' to confirm with user. Otherwise 'approve'.
```

**After a file edit.** Code Quality Checks enforces quality automatically by running linters or formatters. It is a PostToolUse command hook, matcher "Write|Edit", that calls `bash ${CLAUDE_PLUGIN_ROOT}/scripts/check-quality.sh`.

**On a notification.** Notification Logging records all notifications for audit or analysis. Its Notification command hook, matcher "*", runs `bash ${CLAUDE_PLUGIN_ROOT}/scripts/log-notification.sh`. The stated uses are tracking user notifications and integration with external logging systems.

**Before stopping.** Test Enforcement is a Stop prompt hook with matcher "*". The prompt says to review the transcript and, where Write/Edit tools modified code, to verify that tests were executed. If none were run, it blocks with the reason 'Tests must be run after code changes'. The aim is to uphold quality standards and prevent incomplete work.